**Require SSO for Claude** and **Require SSO for Console** force users to log in with single sign-on (SSO), so they need attention before the SSO connection is removed. An administrator of a Claude Team plan, Enterprise plan or Claude Console organization who intends to disconnect SSO fully should check both toggles and turn off whichever is on. Leaving one enabled while deleting the connection can block people from signing in until the change takes effect.